Every new hire at Amara's design studio needs the same eight setup steps. When she asks an AI agent to handle onboarding, she describes the steps from memory, so the order changes each time and she can't later say which procedure was used.

Agent Skills provide repeatable workflows for exactly such work: they turn multi-step tasks into consistent, auditable procedures. A skill is a folder containing a `SKILL.md` file with metadata and instructions.

Amara writes the eight steps in order as the instructions, and sets a `name` and a `description` about onboarding new staff. When a task matches that description, the agent reads the full instructions and follows them. The procedure now exists as written text in a version-controlled folder, which she or anyone else can read to check what the agent was told to do.